Jonas, a data journalist who codes in Go, wants Claude to read public web pages and run calculations on the numbers it finds. A teammate told him to use the newer dated versions of those two tools, but his copy of anthropic-sdk-go, version 1.48.0, predates them.

The tools are code execution and web fetch, and the Anthropic Go SDK added the newer versions in June 2026. Version 1.51.0, released on 2026-06-18, added support for the `code_execution_20260120` tool. Version 1.53.0, released on 2026-06-29, added support for the 20260318 web fetch tool.

The date in a tool's name is not the date the SDK gained it: `code_execution_20260120` reached the Go SDK five months after the date in its identifier. Jonas needs 1.53.0 or later to have both.